Priya runs a small web agency. She asked an automated helper on a GitHub issue to correct a broken footer link on a client's site, and now she wants to know how the fix becomes something her team can review and merge.

With Claude Code Action, Anthropic's GitHub action for pull requests and issues, Claude prepares the pull request in two parts. First it creates commits on a branch; for work started from an issue, that is always a new branch. Then it links back to a prefilled PR creation page on GitHub. Priya follows that link, finds the pull request form already filled in, and can open the pull request from there. The link comes through the single comment that Claude updates with its progress and results.